A data engineer has Claude halfway through rewriting a pipeline when she gets curious about why one function was structured a certain way. She wants to ask, but worries her question will steer the ongoing job off course. The Claude Code desktop app, redesigned in April 2026, has side chats for this situation.

A side chat branches off a conversation so a question can be asked mid-task. She opens one with ⌘ + ; or Ctrl + ;. The side chat pulls context from the main thread, so it knows what the rewrite has covered so far. Nothing from the side chat is added back to the main thread, however. Anthropic designed it this way to avoid misdirecting tasks, so her question stays out of the thread driving the pipeline rewrite.